The Felt MCP (Model Context Protocol) server, described in the Felt Maps listing on the Claude marketplace, lets Claude run geospatial analysis end-to-end, according to that listing. One part of this is querying connected databases and storage with spatial SQL. The listing names five such systems: Databricks, Snowflake, BigQuery, PostgreSQL and S3.